Auto-compact in Claude Code has a per-model auto setting, and version 2.1.334 changed it to near 400K on most current 1M models. The new value also covers `-p` runs and SDK runs. At release the change was still rolling out, though it was already on for sessions using third-party providers or with telemetry off. The changelog points users to `/autocompact`. Version 2.1.334 also put an Auto-compact window row in `/config`, where the size that `/autocompact` sets can be seen and changed.